`max_workflow_runs_error` has exactly one home among the dynamic workflow events of Claude Managed Agents (beta): the `error.type` field of `workflow_run.error`. It signals that the server refused to start a run because the limit on open runs (10 by default) had been reached. A refused start produces no run, and without a run there is nothing to end. For that reason the value is never found in `result.error` on `workflow_run.status_ended`, the event that records how an existing run finished.